# Questions and answers on `skill/templates/tool_spec.md`

**What is this file?**
It is the template that Anthropic's single-agent-loop-kit uses to specify a tool for an agent. The kit is a reference implementation, no longer taking changes in the sense that it is not maintained and not accepting contributions, for moving a system of specialist subagents toward a single agent loop.

**Which fields does an author complete?**
The spec begins with what the user wants when the tool is called and the description the agent sees. It then covers the inputs (name, type and notes), the APIs the tool wraps, and the preconditions checked inside the tool along with their failure messages. It ends with what the tool returns, whether it changes something, and what it replaces.

**How long should the description be?**
One or two sentences. In that space it has to tell the agent both what the tool does and when to use it.

**Where do preconditions go, and who is the failure message for?**
The checks run inside the tool itself. Each is paired with the message returned when it fails, and the agent is the reader: the template says to "Write the message so the agent can act on it or explain it to the user."

**What happens if the tool changes something?**
The author answers yes or no. When the answer is yes, the tool goes behind the harness's approval step, the harness being the code that runs the agent loop.

**What belongs under "Replaces"?**
That field lists the subagent tools or prompt rules that are no longer needed once the new tool exists.